While refactoring a crossword-setting assistant, a developer has three edits queued. One spells out a setting that had been left at its default, one changes how Claude's reasoning is displayed, and one alters the reasoning allowance partway through a session. She wants to know which could undo the savings from cached conversations.

On the Claude API, the first two are harmless. Setting a value to its default keeps the prompt cache for tools, system prompt and messages. Changing the thinking `display` setting between requests keeps all three too.

The third edit costs something. A change to `budget_tokens`, or to `thinking.type`, misses the cache for messages. It can also miss for tools and system prompt, depending on the model. She can ship the first two edits freely and should hold `thinking.type` and `budget_tokens` steady within a session.